**Adding to what Claude Code does by default**

When a project needs more than Claude Code's defaults provide, the developer chooses among several extension mechanisms. A rule that cannot bend belongs in a hook, which the harness enforces whatever the model decides. Guidance that Claude should read and apply with its own judgment can go in a skill. Parallel work, noisy output, and independent review suit subagents, though each of those uses spends additional tokens. Two further options exist: the open standard MCP and plugins. Together, hooks, skills, subagents, MCP, and plugins are the ways to extend Claude Code.